**Blocking an Anthropic bot from a whole site**

To keep one of Anthropic's web robots away from an entire website, the owner edits the robots.txt file in the top-level directory. An owner with several subdomains repeats the change for each subdomain that should be opted out. For the ClaudeBot crawler, the addition looks like this:

```
User-agent: ClaudeBot
Disallow: /
```

The `User-agent` line says which bot the rule addresses, and the site-wide block comes from the `Disallow: /` directive.